The `claude_gen_file_id` parameter of the Compliance API's generated-file download endpoint, `GET /v1/compliance/apps/chats/generated-files/{claude_gen_file_id}/content`, should be treated as an opaque string. It identifies a file the assistant created via tool use in a Claude chat. The endpoint accepts every id that appears in `chat_messages[].generated_files[].id` of the response from `GET /v1/compliance/apps/chats/{claude_chat_id}/messages`, so a listed id is passed along as it was returned.